A release manager remembers reading that cloud sessions no longer stayed asleep after a container restart. After her team moved to Claude Code 2.1.293, a session with a repeating job stayed asleep anyway, and she wonders whether she misremembered.

She didn't. Version 2.1.290 had fixed cloud sessions staying asleep after a container restart lost a pending `/loop` wakeup or scheduled task, and Claude Code 2.1.293 reverted that fix. After the revert, Claude was no longer told, and the session stayed asleep.

The same release undid a second change. Version 2.1.281 had altered the denial message in auto mode to tell Claude that a denial covers the outcome, not only the exact command. Claude Code 2.1.293 reverted that message change as well, so her notes on both 2.1.281 and 2.1.290 don't describe 2.1.293.